A genealogy app helps users write family histories with `claude-sonnet-5-5`. When a request is refused, it resends the conversation to a different Claude model along with the credit token from the refusal. One developer wrapped that token in an object, and every retry began failing with a 400 `invalid_request_error`:

```text
fallback_credit_token: Input should be a valid string
```

The feature is fallback credit, which is in beta, and its token has two accepted forms. The object form depends on the `fallback-credit-2026-07-01` beta being on the request, and these retries lacked it. Two fixes work: add `fallback-credit-2026-07-01` to the `anthropic-beta` header, or send the token as a plain string again.

When adding the header, keep the betas identical on the refused request and the retry. A beta present on only one of the two can fail the match between them.